**Decision guide: working with an `anthropic_beta_vault`**

The `anthropic_beta_vault` resource belongs to the Anthropic Terraform provider, now in public beta, and manages a vault that holds credentials for agents during sessions. Find the situation that matches yours.

**The vault already exists outside your Terraform configuration.** Import it. The resource supports `terraform import` with the vault's ID as the final argument. In this example, `example_beta_vault` is a sample label:

```shell
terraform import anthropic_beta_vault.example_beta_vault '<vault_id>'
```

**You want to label the vault with your own key-value data.** Use `metadata`, an optional Map of String that accepts arbitrary pairs. Keep it to 16 pairs or fewer, with keys of up to 64 characters and values of up to 512.

**You need to edit the extra `anthropic-beta` header values.** Change the `betas` list, which names additional values to send in that header. An edit to this list alone is an in-place update of the resource.

**The API has stopped accepting one of those values.** Fix the `betas` list, then run `terraform apply -refresh=false`.

**You intend to destroy or replace the vault.** Check `deletion_protection`, the Boolean that decides whether Terraform refuses to destroy or replace the vault, which deletes it. Its default is `true`. Set it to `false`, apply that change first, and only then carry out the destroy or replacement.

**You want Terraform to keep refusing those operations.** Leave `deletion_protection` unset or set it to `true`.